**Q: Any way to see plan or provider in Claude Code telemetry?**

A: Claude Code 2.1.317 added four attributes to its OTel (OpenTelemetry) output, and two of them are named for exactly those things. The full set is:

- `anthropic.plan`
- `anthropic.seat_type`
- `anthropic.provider`
- `anthropic.custom_base_url`

They were added to all three kinds of OTel data that the 2.1.317 changelog entry names: metrics, events and spans. All four names start with the `anthropic.` prefix, so look for that prefix when you check the telemetry from Claude Code 2.1.317.